**First week with Claude in Java. Users upload PDF manuals and I want to ask questions about them. What object represents the PDF?**

A PDF goes into a document block, which the Claude Java SDK calls `DocumentBlockParam`. Its builder needs a source. For an uploaded file that you have encoded as a base64 string, use `Base64PdfSource`:

```java
import com.anthropic.models.messages.DocumentBlockParam;

DocumentBlockParam doc = DocumentBlockParam.builder()
    .source(Base64PdfSource.builder().data(base64String).build())
    .title("My Document")
    .build();
```

When the manual is hosted online, swap the source line for `.source(UrlPdfSource.builder().url("https://...").build())`. The `.title(...)` call is optional with either source. To send the block to the Claude API, wrap it with `ContentBlockParam.ofDocument(doc)` and include it in the list you give to `.addUserMessageOfContentBlockParams(...)`.